A customer types "Where is my order #1234?" into a shop's chat widget. Lucía, the developer, wants to open an agent conversation and deliver that question in one request.

Create Session in Claude Managed Agents (`POST /v1/sessions`, beta header `managed-agents-2026-04-01`) accepts the opening message in its body. `agent` names the agent, and an ID string pins its latest version for the session. `environment_id` identifies the environment that defines the container configuration. `title` labels the session, and the `initial_events` array carries the first message as a `user.message` event with text content.

```json
{
  "agent": "agent_011CZkYpogX7uDKUyvBTophP",
  "environment_id": "env_011CZkZ9X2dpNyB7HsEFoRfW",
  "initial_events": [
    {
      "content": [
        {"text": "Where is my order #1234?", "type": "text"}
      ],
      "type": "user.message"
    }
  ],
  "title": "Order #1234 inquiry"
}
```

Lucía's backend fills in the customer's words as `text` and uses her own agent and environment IDs.